Crossword setters at a small puzzle publisher want a checker that reasons carefully about whether a cryptic clue really yields its answer. Their developer, using the OpenAI Python SDK against the Claude API, is hunting for the switch that makes the model deliberate first.

The capability is thinking, and on Claude 5 and later models and on Claude Mythos Preview it needs no switch. Thinking is on by default for those models, so requests through the OpenAI SDK compatibility layer should leave the `thinking` field out.

```python
response = client.chat.completions.create(
    model="claude-opus-5-6",
    messages=[{"role": "user", "content": "Does this clue work? Flower of London (6)"}],
)
```

Here `client` is an `OpenAI` client whose `base_url` is `https://api.anthropic.com/v1/`. Other Claude models differ: they need `thinking` set to `enabled` with a token budget. The response from the layer does not contain the thinking itself.